"Learn to work agentically" belongs to Claude Academy's AI Fluency for Scientists (beta) course. It notes that in a chat you direct every step, so the AI saves you time only while you are there. Its lessons show how to hand over a whole workflow and how to know whether you can trust the result. You finish with a tested skill that does part of your work the way you would, and an agent that reports on your field every week.